A beekeeping-records app has one developer, and she juggles two sets of Claude credentials on her laptop. She wants a simple rule for which set a bare command will use.

In `ant`, the Claude Platform CLI, each sign-in is saved under a profile, and one profile is the active one. A command that names no profile falls back to the active profile, and that includes `ant auth login` itself. The active profile is `default` until another one is made active.

Signing in while naming a profile makes that profile active. The name can come from the `--profile` flag or from the `ANTHROPIC_PROFILE` environment variable.

```bash
ant auth login                 # active profile: default, until changed
ant auth login --profile work  # work becomes the active profile
ant auth login                 # now signs in under work
```

An asterisk in the output of `ant profile list` shows which profile is active.